Firecrawl is a software startup based in North America. According to Anthropic's case study of the company, Firecrawl helps more than 1.5 million users pull information from the live web into the AI tools they already work in, and its customers include Replit, Zapier and Retell. Its Alexandria library gives AI agents a single API that covers official data providers, Firecrawl's own indexes and the live web.